The `/tabular-review` skill in Anthropic's corporate-legal plugin prepends a work-product header, taken from `## Outputs` in the plugin config, as the top row of its table. A distribution note goes alongside it. The note says the review derives from documents that may be privileged, confidential, or both, and that it inherits their privilege and confidentiality status. It warns that "distribution beyond the privilege circle can waive privilege" and advises: "Store with the matter's privileged files and make distribution decisions deliberately."